**Q: Claude Code failed to refresh my login and the message mentions disk space. Surely storage has nothing to do with signing in?**

It can. A Claude Code login refresh can fail when the disk holding the Claude Code config directory is full, or when your disk quota on that disk is used up. That directory is `~/.claude` by default. The error appears in one of two forms:

```
Could not refresh your login: the disk that holds the Claude Code config directory (~/.claude by default), or your disk quota on it, is full
Failed to refresh OAuth token: the disk that holds the Claude Code config directory (~/.claude by default), or your disk quota on it, is full
```

Both count as authentication errors. Check the disk and your quota, since the message names either as the possible cause.